Ingrid runs a Claude Agent SDK agent that maintains product listings for an online shop. Whenever a tool call needs someone's say-so, she wants her own code involved in the decision, using the shop's rules about which actions are routine.

The `PermissionRequest` hook fits. Hooks are callback functions that the SDK runs in response to agent events, and this one fires when a tool call needs a permission decision. Its purpose is custom permission handling. It is one of the events available in both the Python and TypeScript SDKs.

Ingrid adds a `PermissionRequest` key to the `hooks` field of her agent options, which is `ClaudeAgentOptions` in Python or the `options` object in TypeScript. The value is an array of matchers holding her callbacks. The trigger differs from `PreToolUse`, which fires on a tool call request.